**Which terminal an agent team needs**

Any terminal can run a Claude Code agent team, the experimental feature where a lead session coordinates teammate instances, provided you stay with the default. That default is called in-process mode. A terminal requirement arises only when you want teammates displayed in their own panes: you then need either tmux or iTerm2, and the display is known as split-pane mode.